`mcp-page-authoring` is the skill in the Unbounce Landing Page Builder plugin for Claude that sets out best practices for authoring a Classic Unbounce landing page from HTML/CSS/JS. The work goes through Unbounce MCP, and the skill's marketplace description names three tools:

- `create_page_from_html`
- `create_variant_from_html`
- `update_variant_from_html`

AI Builder v1 pages are covered by a separate skill, `mcp-ai-builder-authoring`.